**Thinking blocks and redacted thinking blocks**

Thinking blocks and redacted thinking blocks are two kinds of block that a Claude API response can contain in connection with thinking, the reasoning that Claude does before it answers. Working with them involves summaries and signatures. The blocks can be streamed, and an application can send them back to the API. Writing the summary of the thinking has no charge, while a block from an earlier turn that stays in the context is billed as input at the length of the full thinking.